**Three years: how long a GPLv3 source offer must last**

At least three years, and as long as spare parts or customer support are offered for the product model: that is the required validity of a written offer accompanying GPL-covered object code in a physical product. Anyone holding the object code can use it to obtain the Corresponding Source, the code for building and modifying the work. It comes either on a durable physical medium priced at no more than the reasonable cost of physically conveying it, or by no-charge copying from a network server. This is section 6(b) of the GNU General Public License v3.0, printed for FFmpeg 7.0.2 in THIRD_PARTY_NOTICES.md of Anthropic's anthropics/skills repository.